**Design note: laying out Google Cloud projects for an EFS platform**

A platform offering Enterprise Frontier Safeguards (EFS, beta) on Claude Models on Google Cloud (Google managed) separates EFS traffic from other traffic by Google Cloud project. Four constraints shape the layout.

*The EFS project carries only EFS end customers.* For the models EFS covers, this project rejects any request that lacks an active user profile, the per-customer record whose ID accompanies each request. Internal traffic and customers without EFS therefore go in other projects.

*Customers with their own storage need different sending projects.* If an end customer holds the key and bucket, their Messages API requests cannot use the project in which the platform saved its bucket. The account team sets up projects for them. Those projects need two properties: no EFS bucket is set on them, and no other organization uses them for EFS. Breaking either can make requests fail or keep data from ever arriving in the customer's bucket.

*A bucket-holding project belongs to one organization.* Buckets that the platform sets on a customer's profile count as the platform's. Where another organization, whether the customer's own or a different platform's, has kept EFS buckets in that project during the past 33 days, the customer needs a separate project.

*Network and sharing policies can block setup.* Domain-restricted sharing and VPC Service Controls both call for a conversation with the Anthropic account team beforehand, and the Google Cloud account team can assist as well. A VPC Service Controls perimeter has to admit the EFS service accounts, which appear in `cms-setup/accounts.tf` in the Terraform module and in the commands for linking a project and granting key access.